**Q: I keep seeing the word "server" twice in the Claude Academy MCP chatbot project. I figured "our server" and "the MCP server" were the same thing. Are they?**

No, they are separate pieces. In the CLI chatbot project from the Claude Academy course "Claude with Google Cloud's Vertex AI", "our server" means the application's own server, and it holds the MCP (Model Context Protocol) client inside it. The MCP server sits apart from it. The client and the MCP server communicate in both directions, and the MCP server's tools are what read and update the documents. Picture the chain this way: the application's server contains the MCP client, the MCP client talks back and forth with the MCP server, and the MCP server's tools act on the documents.